Time to first token (TTFT) measures how long it takes to generate the first token of a response. It is one component of overall latency rather than a synonym for it, because it covers specifically that first token. The Claude documentation used as the knowledge base in the Claude Cookbook guide "Retrieval augmented generation" (published July 2, 2024) described the relationship between TTFT and latency this way.